# Troubleshooting: Admin API writes return 400 in a Claude Enterprise organization with single sign-on

**Symptom.** A script lists the members of your Claude Enterprise organization without trouble, but creating an invite, updating a role, or removing a member returns 400.

**Likely cause.** Your identity provider controls the thing that the script is trying to change. Match the failing call to your configuration:

| Failing operation | It returns 400 when the identity provider... | Configuration |
| --- | --- | --- |
| Invite creation | provisions users automatically | JIT or SCIM |
| Role update | manages roles | advanced SSO or advanced SCIM provisioning |
| Member removal | manages membership | SCIM provisioning |

**What still works.** Reads succeed under any single sign-on mode. So does signing a member out everywhere, a beta operation called with `POST /v1/organizations/users/{user_id}/sign_out`. An organization on SCIM provisioning therefore cannot remove a member through the API, but it can still use the API to end that member's sessions.

**Other limits to rule out.** Two restrictions are separate from the table above:

- Invites and role updates can assign only `user` or `managed`. The owner and membership admin roles are handed out in claude.ai organization settings, and the API will not modify or remove a member who already holds an administrative role.
- Group membership has its own rule. `DELETE /v1/organizations/rbac_groups/{rbac_group_id}/members/{user_id}` takes one member out of one group, but for a `scim` group (one that your identity provider provisioned) the change belongs in the identity provider.